**Running a command every time a session starts**

Analysts at a county budget office run the same setup command by hand before each working session with Claude, and they often forget. Priya, who builds their tooling, wants it to happen without anyone remembering.

A hook in a Claude for Government plugin fits. A plugin is a package that changes how Claude works, and hooks are set by the plugin's author to run automatically at defined points during a session, such as a command that runs when a session starts. Priya puts the hook in the package's `hooks/` folder, which takes `.json` files, and an administrator uploads the plugin on the **Plugins** card under **Settings > Config**.

Hooks run on the member's machine. The upload preview's **Runs code** marker warns that a plugin can run code there, and the administrator confirms trust in a marked package before it is added.